Claude Mythos 5.2, Claude Mythos 5.1 and Claude Mythos 5 are limited-availability models on Claude Platform. Only organizations verified through Anthropic's verification programs can use them, and the Cyber Verification Program is one example of such a program. To request access to a Mythos model, an organization applies to the verification program that covers its use case.